**`agent_with_overrides` on Amazon Bedrock**

`agent_with_overrides` is a `type` value for the `agent` object in a Claude Managed Agents create-session request on Amazon Bedrock (beta). The object names the agent by `id` and may supply `mcp_servers`, `model`, `skills`, `system` and `tools`. Each supplied field replaces the agent's value for this session only, and the agent resource stays as it was. An optional `version` selects a specific agent version; omitted or null, it means the latest.

```json
{
  "agent": {
    "type": "agent_with_overrides",
    "id": "<agent ID>",
    "system": "Answer in short bullet points.",
    "version": 2
  },
  "environment_id": "<sandbox ARN>"
}
```